A team building a podcast-editing tool tries to renew an attestation a week before it runs out, and the Security posture page in claude.ai refuses the save over a comment. One member suggests waiting for the attestation to lapse and then starting fresh.

Waiting does not remove the block, because the arrival of the end date does not end a refusal. The date also keeps approaching: a refused renewal does not move it, so the attestation ends when that date arrives, even while the team waits for an answer. After it ends, Anthropic keeps storing the attestation and its comment.

The team should act on the message it got. For a comment that the page no longer shows for the organization, it contacts the Anthropic account team. For a comment that couldn't be loaded, it reloads the page and tries again.